When every credit in a Claude Console organization has been spent, both the monthly amount included with a Claude Max, Ultra, or Team plan and anything purchased, calls to the Claude API no longer go through. A developer reading application logs can recognize this state by the text that the requests return:

```text
Your credit balance is too low to access the Anthropic API. Please go to Plans & Billing to upgrade or purchase credits.
```

Buying credits or enabling auto-reload at `platform.claude.com/spending/billing` lets development continue.